**Q: I've got a little PHP app using the Claude SDK's tool runner, and sometimes my tool's closure throws. What happens to that exception, and can I peek at it or swap the text before it goes out?**

The tool runner is the beta helper that executes tools when Claude calls them and handles the back-and-forth. In PHP, an exception thrown from a tool's `run` closure gets caught by the runner and sent to Claude automatically as a tool result with `is_error: true`.

As for peeking, the PHP runner doesn't currently expose tool results ahead of appending them to the conversation. When you need to look at the error content or replace it, switch to the manual `pushMessages()` pattern, the same approach PHP uses for modifying tool results.